A product manager keeps a private note listing which outside tools Claude can use in each of her Slack channels. The note goes stale, and she keeps messaging the admin to confirm it.

Claude Tag, which puts Claude in Slack for Team and Enterprise organizations, shows this information itself. While signed in to her Claude organization, she finds any Claude reply in the channel and clicks **Configure** in its footer. That displays the channel's connections, meaning the external services an admin has connected for that channel.

Two limits apply. She has to be signed in to the Claude organization, and replies in org-shared channels carry no Configure link at all. Where the link is missing, she can ask in the channel instead: `@Claude what can you access from this channel?`